# Briefing: Slash Commands as Interactive Wizards

**Subject.** The interactive-commands reference of the command-development skill, which ships in the plugin-dev plugin of Anthropic's `anthropics/claude-plugins-official` repository and covers Claude Code slash commands.

**Main claim.** The reference closes by saying that with AskUserQuestion, "commands become interactive wizards that guide users through complex decisions while maintaining the clarity that simple arguments provide for straightforward inputs." AskUserQuestion is the tool a command uses to present questions whose options each have a label and a description.

**What such a command looks like.** The skill's combined example declares one argument and two tools:

```markdown
---
argument-hint: [project-name]
allowed-tools: AskUserQuestion, Write
---

Setup for project: $1

Now gather additional configuration...

Use AskUserQuestion for options that require explanation.
```

The straightforward input, the project name, comes in through `$1` and is echoed in the line "Setup for project: $1". Everything after that is the wizard portion, where AskUserQuestion collects further configuration.

**When users get stuck at a prompt.** If a user cannot make a selection, the skill's troubleshooting list directs the author to four things:

- whether the option labels are clear,
- whether the descriptions are helpful,
- whether the question offers too many options,
- whether the `multiSelect` setting is right.

The last item refers to a field on each question in the tool's parameters, shown in the skill as:

```typescript
multiSelect: false,     // true for multiple selection
```

A question meant to accept several answers, such as a list of features to enable, uses `multiSelect: true`.